**I thought Claude Cowork could only browse if you install the Chrome extension. Is that still the case?**

It isn't. Claude Cowork also has a browser built into the Claude Desktop app, and there is nothing to install for it. The built-in browser is rolling out gradually, so it may not have reached you yet.

Which browser Cowork uses by default depends on your setup. If you already use the Claude in Chrome extension, it remains your preferred browser for Cowork. If you don't, Cowork uses the built-in browser by default. You can pick either one yourself in Settings > Cowork > Preferred browser.